Live translation in the Claude app, announced in beta on December 17, 2026, is started in three steps. The user first updates the Claude app on their phone, then starts a chat, and then asks Claude something like "Help me talk with someone who speaks French." Anthropic gives that wording as an example request. The feature has Claude translate out loud between the user and the other person.